No chat is rendered in the Streamlit app of Anthropic's computer use demo while the sidebar's API key for the Anthropic provider is empty. The field can be filled in ahead of time from the container's environment, which suits a headless Playwright run. According to the `verify` skill in the claude-quickstarts repository, the variable that does so is `ANTHROPIC_API_KEY`, which the skill supplies when it starts the `cu-verify` container.